**How to refresh the overview page the way `wrap-up` does**

In Anthropic's launch-your-agent repository, `agent-overview.html` is the page that shows a founder their Claude Managed Agent. The `wrap-up` skill gives Claude this procedure for bringing it up to date.

1. **Load the key.** If `my-agent/.env` contains one, `source` it:

```bash
source my-agent/.env
```

2. **Fetch live state from the API.** Collect `status` and `outcome_evaluations[]` for every session, `status` and `schedule.upcoming_runs_at` for the deployment, and the most recent `usage`. Parse the responses in python with `strict=False`; the skill rules out jq.

3. **Check that both files exist.** The page depends on `overview.css`, which is linked from the HTML and never inlined. When the HTML or `my-agent/overview.css` is missing, copy the CSS out of the launch-your-agent skill's `references/` folder first and then write the HTML a single time.

4. **Otherwise, edit in place.** Change only the slots that differ: the status pill, top-bar IDs and stat cells, run-log rows, eval verdicts, the schedule with its next run times, Console links, and the v1/v2 next directions. Do not rewrite the whole file.

5. **Keep to the skill's voice.** The tone is celebratory, warm and compact, enumerable material belongs in tables, and unverified timings are omitted. Use the real primitive names, which are Outcome, Session, Deployment, Vault and Memory store, and gloss each plainly on first use. Although `usage` is refreshed, per-run and per-month spend figures are not volunteered, and cost is discussed only when the founder asks.